Claude Cowork should not be used for highly sensitive personal data that lies outside the boundary an organization's IT team has explicitly approved. Cowork is an autonomous tool with file, app and connector access, and this kind of data is one of the cases where it isn't the right choice. The condition is explicit approval, so the relevant question for a user is whether IT's approved boundary covers the data.